`async_tools` is the session setting that turns on async tools in Claude Managed Agents, so that the agent can keep working while its tool calls run. Set it when you create the session:

```json
"async_tools": {"type": "enabled"}
```

The feature is in beta, so the required beta header `managed-agents-2026-04-01` must be sent as well. The session also needs a model that your platform lists for async tools, such as Claude Sonnet 5.6, which all three supporting platforms list.